**Q: We once sent `disableAutoUpdates: true` from our bootstrap server. The server now returns errors, so the block will expire eventually, right?**

No. On Claude Desktop 7.37095.0 or later, the device remembers `disableAutoUpdates` set to `true` from your bootstrap server, the endpoint that returns each user's configuration. Updates then stay blocked at each launch, with no time limit.

The block lifts when the app gets a usable response from your server at a launch, and that response either leaves out the key or sets it to `false`:

```json
{ "disableAutoUpdates": false }
```

It ends at that launch or at the next one. A `401`, a `5xx`, or a response to a request with nobody signed in doesn't end it. Signing out of Claude Desktop does, because that deletes the saved record.